**Designing a multi-turn tutoring app on the Claude API with prompt caching. Quiz turns and feedback turns return different JSON. How do I keep the cache alive?**

Hold `output_config.format` steady for the whole conversation thread. That field carries the schema for JSON outputs, and changing it invalidates any prompt cache for the thread. Alternating between a quiz schema and a feedback schema would therefore invalidate the cache at each switch.

One way around this is to design a single schema that covers both kinds of turn, with every key listed, and send that same format on each request. If two separate shapes matter more to you than the cached context, you can still switch, knowing that the thread's cache is invalidated when the format changes.